**We run several self-managed clusters at different sites, all with private issuers on one identical URL. How should I lay out Anthropic federation issuers and rules?**

Go one issuer per cluster. In Workload Identity Federation (WIF) for the Claude API, an issuer with an `inline` JWKS holds signing keys that you paste in, and Anthropic only compares its `issuer_url` with the token's `iss` claim, never contacting the URL. When clusters share that URL, register each cluster's JWKS as a federation issuer of its own.

Run `kubectl get --raw /openid/v1/jwks` inside each cluster and supply the contents of that cluster's `keys` array to its issuer. Then bind each cluster's federation rules to that issuer alone, through the rule's `issuer_id` (`fdis_...`).